A front-end lead works in a sprawling repository that holds several apps and their compiled output. Partway through the day, her AI coding assistant is using far more of her laptop's memory than she can spare.

The troubleshooting guide in Anthropic's anthropics/claude-code-monitoring-guide repository lists this as high memory usage with large codebases, where Claude Code consumes excessive resources. It recommends three measures. She can use the `/compact` command regularly, which reduces context size. She can close and restart Claude Code between major tasks. And she can add build directories to the project's `.gitignore` file, for which the guide gives these entries:

```gitignore
node_modules/
dist/
build/
.next/
```

The first two are habits for her working sessions, while the `.gitignore` change is an edit to the project itself.